**Once BM25 has weighted the words in my query, how does it pick which chunks come back?**

The last of BM25's four steps returns the documents that contain more instances of the higher-weighted query terms. BM25 (Best Match 25) is a lexical search algorithm for RAG systems, and by this point it has already split the query into terms, counted their frequency across all documents, and given rarer terms more importance. For the query "a INC-2023-Q4-011", used in the Claude Academy course "Building with the Claude API", the rare incident ID carries high importance and "a" carries little. Chunks that mention the ID are therefore prioritized over chunks that only contain "a".